**When several scripts touch the shell**

A developer runs a photo-library agent that resizes images and builds thumbnails. While planning the workflow, he assumes that shell commands always come from a single caller, so he pictures one tidy sequence of direct tool calls.

That picture changes in a Claude Managed Agents (beta) session that has async tools. In such a session, the agent calls its tools from scripts, and several scripts can use the shell. The shell comes from `bash`, the built-in tool that runs bash commands in a shell session and belongs to the `agent_toolset_20260401` toolset.

For the photo agent, a script that resizes images and another that builds thumbnails could both use the shell. If his sessions use async tools, he should plan and debug on the basis that tool calls originate in scripts and that more than one script may run shell commands.